TAG-SETUP.md is a file in Anthropic's On-Call Kit (GitHub repository anthropics/oncall-kit) that explains how to get Claude Tag, meaning @Claude in a team's Slack channels, ready for the kit. It divides the work into three parts: the steps a team member can take alone, the steps only the Claude organization's Owner can take, and the message to send that Owner. The work it describes should be finished before the kit's setup Phase 4, and Phase 0 of setup reminds the user to do it.